The "From 0.16.0" group is one of several sets of upgrade changes for self-hosted Claude Managed Agents 0.20.0, each named for a starting release. An operator works through the groups, newest first, down to the one that matches the installed release and then moves on to stopping running work. A deployment on 0.17.0 therefore never needs the "From 0.16.0" items. A deployment on 0.16.0 handles them in addition to everything under "From 0.17.0" and "From 0.18.0".